**I signed in to AWS once when I set up Claude on Bedrock, so I assumed I was done. Isn't that login permanent?**

No, the credentials expire. When you use IAM Identity Center to call Claude in Amazon Bedrock, you sign in with this AWS CLI command:

```bash
aws sso login
```

It opens your browser. After you finish signing in there, the terminal prints a line starting with "Successfully logged into Start URL", and the CLI holds your credentials. Those credentials are short-lived keys that prove to AWS who you are.

When they expire, run `aws sso login` again to get fresh ones. An expired sign-in is also the first thing to rule out when a request to Claude is refused with a permission error.